**`mcp_servers` vs. `mcp_server_errors` in Claude Code's init event: what's in each?**

Both are arrays in `system/init`, the session metadata event in the `stream-json` output of a `claude -p` run.

- `mcp_servers` lists the MCP servers in the session, each with `name` and `status`.
- `mcp_server_errors` lists the `--mcp-config` entries that config validation skipped, each with `name`, `type`, and `message`.

A skipped server is absent from `mcp_servers`, so don't look for it there with a failed status. It shows up in `mcp_server_errors` instead. Claude Code omits the `mcp_server_errors` key when there are no errors, which means a CI gate can simply fail on a non-empty array and should treat a missing key as a pass.